Identical request bodies, different outcomes: a developer at a board-game café sends a rules question to Claude from a server-side script and it works, then sends it from a webpage's code and it is refused. He wants to know how the Claude API tells them apart.

The difference is the `Origin` header. Browsers attach it, while server-side HTTP clients normally don't. Two rules apply only to requests that include `Origin`:

- The request must carry `anthropic-dangerous-direct-browser-access: true` to be accepted.
- Some organization and workspace settings, including legacy zero data retention (Legacy ZDR) and HIPAA readiness, block the request even when that header is there.

His script sends no `Origin`, so neither rule touches it. The webpage's request falls under both. Moving the call to a back end that creates a new request avoids them and keeps the credential out of the page.